Aura Intelligence's initial system, built without AI capabilities, categorized job roles through basic manual lookups and fuzzy matching, a technique that pairs text strings that are similar but not identical. Anthropic's case study explains that this manual approach couldn't capture industry context. Its example is the title Vice President, which typically denotes a mid-level position at a bank but indicates senior leadership in tech.